# Briefing: bringing four Claude for Legal plugins into Claude Cowork

**Subject.** Installing `commercial-legal`, `corporate-legal`, `privacy-legal` and `product-legal` from the GitHub repository anthropics/claude-for-legal.

**Installation.** Open the Cowork tab and click Customize in the left sidebar. Either click Browse plugins and install the ones wanted, or upload a zipped plugin directory as a custom plugin file. Afterwards, relevant skills fire on their own, slash commands appear via `/`, and scheduled agents run at the cadence their frontmatter sets.

**Time and material.** Each plugin is tailored by a cold-start interview lasting 10–20 minutes. Gather seed documents beforehand, such as a playbook, a prior review memo or a signed MSA; the README says more seed material is better. A quick start option gets a user productive in 2 minutes, to be refined later.

**What each plugin brings.**

- Contract work sits in `commercial-legal`: playbook-aware review of NDAs, vendor agreements and SaaS subscriptions, plus amendment tracing, escalation routing, stakeholder summaries and a renewal register that raises cancel-by alerts.
- For `corporate-legal`, the centre is M&A diligence in tabular form with a citation per cell. Around it are closing checklists, disclosure schedules, board minutes, written consents, post-close integration and an entity compliance tracker.
- With `privacy-legal`, a triage step sorts matters into PIA, DPIA (the two impact-assessment routes) or proceed. The plugin adds PIA generation, DSAR (data subject access request) response, DPA review from the controller or processor side, and a policy monitor watching for drift between policy and practice.
- Launch review against house risk calibration belongs to `product-legal`, along with feature risk assessment, a marketing claims check and "Is this a problem?" triage for questions asked in Slack.

**Caveat.** A lawyer reviews and takes professional responsibility for every output.